**Capping a single wait at 600 seconds in a Go agent for Claude**

Async tools on the Claude Messages API leave all waiting to the application, which declares a wait tool along with the longest single wait that it will apply. For a 600-second cap in Go, the entry in `tools` is `{OfWaitTool20261101: &anthropic.WaitTool20261101Param{MaxWaitSeconds: anthropic.Int(600)}}`. Slow calls get an immediate first answer, an `anthropic.ToolResultBlockParam` whose `Status` is `anthropic.ToolResultBlockParamStatusRunning`, and a second result once the work ends. Ten retries per request come from creating the client as `anthropic.NewClient(option.WithMaxRetries(10))`.